# Design note: benchmarking a new protocol with the ClinicalTrials.gov connector for Claude

**Goal.** A protocol writer must choose endpoints (outcome measures) for a new trial and wants precedent from ClinicalTrials.gov, the clinical trial registry that Claude can reach through its ClinicalTrials.gov connector.

**Main tool.** `analyze_endpoints` exists for protocol design benchmarking and for learning which measures are standard in a disease area. It has two modes:

- *Aggregate analysis* identifies common endpoint patterns across multiple trials in a therapeutic area. It fits a prompt like "What are the most common primary endpoints used in Phase 3 diabetes trials?"
- *Single-trial analysis* returns all endpoints for one NCT ID, the identifier of a specific trial.

**Supporting tool.** Endpoints are only part of a precedent study. Given the NCT identifier, `get_trial_details` supplies the rest of the protocol: design and methodology, full inclusion and exclusion criteria, enrollment targets, sponsor details, all locations with contact information and links to published results. It also lists primary and secondary endpoints with measurement timeframes.

**Data basis.** The connector queries the RESTful API v2 of ClinicalTrials.gov, which accesses a PostgreSQL database refreshed daily with sponsor-submitted registration data. Outcome measures, eligibility criteria and study design parameters are structured fields, as are interventions, locations and conditions (in MeSH terminology).

**Who else benefits.** Beyond endpoint choice, protocol writers and clinical operations teams use the connector to design eligibility criteria and estimate enrollment timelines. Pharmaceutical and biotech companies benchmark study designs and analyze competitor pipelines with it. Regulatory affairs professionals look for precedent trials and verify registration compliance, while medical affairs teams and health economists identify evidence gaps and support payer value dossiers.